An engineer at an insurance firm has been told to get the company's claims-drafting tool, which uses Claude Platform on AWS, onto the new safeguards program. She searches through AWS menus for a single toggle and can't work out where to begin.

Setup for Enterprise Frontier Safeguards (EFS), which is in beta, happens in the Claude Console, and she opens that console from the AWS Console. The work comes in three parts:

1. Add the cloud resources, meaning storage buckets and encryption keys.
2. Turn on EFS for a workspace.
3. Check the setup.

Planning belongs ahead of all three, because some choices can't be reversed. Attaching a customer-managed key, for example, is permanent, and a workspace's AWS region can't be changed after creation. She should also settle which workspaces will use EFS, since it applies to every request in a workspace where it is on.